A cleanup job at a game studio retires old project spaces overnight, and Priya, who is on call, keeps making a manual check each morning to see whether it worked. She would like the job to confirm the result on its own.

The response of Archive Workspace in the Claude API (`POST /v1/organizations/workspaces/{workspace_id}/archive`) gives her what she needs. On success the status is HTTP 200 and the body is a Workspace object, marked by `"type": "workspace"`. In the example response, `archived_at` carries a timestamp. These two fields are an excerpt of that body:

```json
{
  "archived_at": "2024-11-01T23:59:27.427722Z",
  "type": "workspace"
}
```

Priya has the job check for status 200 and write the `archived_at` value to its nightly log.